**Worked example: GitHub access for one subagent only**

A team using Claude Managed Agents (beta) with the Python SDK wants a researcher subagent to use GitHub's MCP server, with no such access for the lead agent that delegates to it. The example uses the `multiagent_20261001` type, which isn't available on Amazon Bedrock.

MCP servers are scoped to the agent: every agent definition declares its own servers and tools. The server therefore goes on the researcher alone.

```python
research_agent = client.beta.agents.create(
    name="researcher",
    model="claude-haiku-5-5",
    mcp_servers=[
        {"type": "url", "name": "github", "url": "https://api.githubcopilot.com/mcp/"},
    ],
    tools=[{"type": "mcp_toolset", "mcp_server_name": "github"}],
)

lead_agent = client.beta.agents.create(
    name="lead",
    model="claude-opus-5-6",
    tools=[{"type": "agent_toolset_20260401"}],
    multiagent={
        "type": "multiagent_20261001",
        "subagents": {
            "type": "enabled",
            "predefined_agents": [{"type": "agent", "id": research_agent.id}],
        },
    },
)

session = client.beta.sessions.create(
    agent=lead_agent.id,
    environment_id=environment.id,
    vault_ids=[vault.id],
)
```

Credentials follow a different scope. The vault holding the GitHub credential is attached to the session, and `vault_ids` apply to all threads, so the researcher's thread receives it. The lead still can't reach GitHub's server, since its definition never declares it. Any inline agent, an unsaved agent with no definition of its own, takes the lead's MCP servers and tools, so it lacks the GitHub server too.

Should the researcher's MCP calls fail to authenticate, compare the credential's `mcp_server_url` with the URL in `mcp_servers[].url`. They must refer to the same server. Dropping the trailing slash from `https://api.githubcopilot.com/mcp/` is harmless because trailing slashes are stripped before matching, but a different path would break the match.